**Raw HTTP call to the Usage and Cost Analytics API, no `limit` set, and the page stops at 20 entries. Where's the rest of my month?**

On the following pages. In this beta API, `limit` is the number of rows per page, 20 by default and settable from 1 to 1,000. The legacy Usage and Cost API used it to count time buckets, so date math predicted the page count. Now the count depends on how many combinations of dimensions have data.

Raise `limit` to cut round trips and keep paging until the end. The SDK and `ant` CLI fetch remaining pages for you. One exception: on the cost endpoint, `limit` doesn't apply to `cost_type` and `token_type` splits, so such pages can exceed it.